While drafting a setup guide for customers of a restaurant reservation system, a developer adds a step: "Enter the address that your agents' sign-in tokens should be aimed at." A colleague asks whether customers set that at all.

They don't. In a workload authorization grant, the short-lived JWT that Anthropic sends for an agent in Claude Managed Agents (beta, available by request), the `aud` claim comes from the receiving company's own metadata. It is an array with a single item, the authorization server's issuer URL, written exactly as that metadata has it:

```json
{
  "aud": ["https://auth.example.com"]
}
```

The MCP server's address travels separately, in the token request's `resource` parameter. When verifying, the authorization server checks that `aud` is exactly its own issuer, either as a string or as the only item in an array.